**Python: tagging agent telemetry with the requesting user and tenant**

*I'm fairly new to OpenTelemetry. My Python web app calls the Claude Agent SDK once per request. What code puts the user ID and tenant ID on that request's telemetry?*

Set `OTEL_RESOURCE_ATTRIBUTES` in the `env` of `ClaudeAgentOptions`, next to your OpenTelemetry exporter variables:

```python
from urllib.parse import quote

options = ClaudeAgentOptions(
    env={
        # ... exporter configuration ...
        "OTEL_RESOURCE_ATTRIBUTES": f"enduser.id={quote(request.user_id)},tenant.id={quote(request.tenant_id)}",
    },
)
```

Here `request` is the incoming request object from your web framework, assumed to carry both IDs. Build these options for each `query()` call, and every span and event from that request carries the user and tenant. The `quote` calls percent-encode the values, which matters because the variable reserves commas, spaces, and equals signs.